**Exhausting a `BetaToolRunner` in Java**

A `BetaToolRunner`, returned by `client.beta().messages().toolRunner(...)` in Anthropic's Java SDK, yields Claude's messages while it runs tools automatically. It is in beta, and it lacks a counterpart to Python's `until_done()` shortcut. The final message is whatever the iteration produced last, so loop until nothing remains and overwrite one variable on each pass. `getWeather` below is a `BetaRunnableTool` created earlier.

```java
AnthropicClient client = AnthropicOkHttpClient.fromEnv();

BetaToolRunner runner = client.beta()
    .messages()
    .toolRunner(MessageCreateParams.builder()
        .model(Model.CLAUDE_OPUS_5_6)
        .maxTokens(1024)
        .addUserMessage("What's the weather like in Lisbon?")
        .addTool(getWeather)
        .build());

BetaMessage finalMessage = null;
for (BetaMessage message : runner) {
    finalMessage = message;
}
```